Claude Code includes 1M context for Max, Ultra, Team, and Enterprise users working with Claude Opus 4.6. Their Opus 4.6 sessions default to the full million-token window automatically. Anthropic said this means fewer compactions, the points at which a session's context is condensed, and more of the conversation kept intact. Before this change, 1M context in Claude Code required extra usage.